**Q: I decrypted my Zoom App's context header and there's no meeting ID. I figure that's normal when the user isn't in a meeting?**

Yes. The meeting ID field, `mid`, is included only if the user is in a meeting. The Zoom Apps architecture reference in the partner-built Zoom plugin (Anthropic's knowledge-work-plugins repository) lists five fields in the decrypted `X-Zoom-App-Context` header, the encrypted header Zoom sends when it loads your frontend. Besides `mid`, there is `uid`, the Zoom user ID, and `aud`, your app's client ID. The issuer appears as `iss`, with the value `marketplace.zoom.us`, and `ts` holds a timestamp.